What gets shut down first? An on-call developer at a veterinary scheduling startup has stopped all clients and now has to take the new release of self-hosted Claude Managed Agents offline on Kubernetes so that the old one can be redeployed.

She begins by finding the server's Deployment through its label. Empty output means checking that `kubectl` points to the right cluster.

```bash
server=$(kubectl -n cma-server get deployment -l anthropic.com/role=server -o jsonpath='{.items[*].metadata.name}')
echo "$server"
```

The dispatcher, which manages sandboxes, stops first, followed by the sandbox pods. She repeats these commands for each environment, with its namespace after `-n`:

```bash
kubectl -n cma scale deployment cma-dispatcher --replicas=0
kubectl -n cma wait --for=delete pod -l anthropic.com/role=dispatcher \
  --field-selector=status.phase=Running --timeout=2m
kubectl -n cma delete pod -l anthropic.com/role=sandbox
```

The servers are stopped next:

```bash
kubectl -n cma-server scale deployment/$server --replicas=0
kubectl -n cma-server wait --for=delete pod -l anthropic.com/role=server --timeout=90s
```